**`too_many_listed_tag_values` and the limit on active values**

`too_many_listed_tag_values` signals that a project tag key's list of values has reached its limit on active values. It arrives with status `400` from the Claude Admin API, where project tags are in beta, in the `error.details.error_code` field. The limit applies to values that are active, and an owner can archive values in claude.ai when the list is full.